**Q: My Python code already uses the regular `Anthropic` client everywhere. Do I really have to switch classes to go through Amazon Bedrock?**

Not if you authenticate with a Bedrock bearer token. The standard client can talk to `bedrock-mantle`, Amazon Bedrock's Messages API endpoint for Claude, once you change two settings. Point `base_url` at `https://bedrock-mantle.{region}.api.aws/anthropic`, with your AWS region filled in, and supply the bearer token as `api_key`:

```python
from anthropic import Anthropic

client = Anthropic(
    base_url="https://bedrock-mantle.us-east-1.api.aws/anthropic",
    api_key=bedrock_bearer_token,
)
```

In that snippet, `bedrock_bearer_token` is a variable holding your token. The base URL stops at `/anthropic`. Your requests also need Bedrock model IDs, such as `anthropic.claude-opus-5-5` for Claude Opus 5.5. Bearer tokens are the only authentication this route accepts; SigV4 request signing calls for `AnthropicBedrockMantle`.